You may prefer to leave a recursive `input_schema` unchanged even though the Claude API returned a `400 invalid_request_error` containing `Circular $ref detected`. That error arises when a tool whose schema has a `$ref` cycle lists a code execution version, such as `code_execution_20260120`, among its allowed callers. The schema is valid for direct calls, so only this tool has to give up programmatic tool calling (calls made from Claude's code), and the request's remaining tools keep it. To restrict the tool, omit `allowed_callers` or give it the value `["direct"]`.